Before writing code that pages through a Claude API list, check the endpoint's reference page to learn which pagination fields apply, because they are not the same everywhere. Listing models with `GET /v1/models`, listing message batches, or calling one of several Admin API endpoints means working with the query parameters `after_id` and `before_id` and reading `has_more`, `first_id`, and `last_id` from the reply. Many other list endpoints instead return a `next_page` cursor that goes back in the `page` query parameter. These are the API's two cursor schemes.